**Say my Claude Managed Agents agent fetches an approved URL that redirects to another domain. Does the redirect slip past the filters?**

No. A URL reached by a redirect is held to the same rules as the URL the agent requested. On October 20, 2026, the `web_fetch` tool in Claude Managed Agents began following the organization's web fetch domain restrictions, which admins set on the **Capabilities** page of the Claude Console.

Two lists now apply, and each URL must pass both: the organization's list, and the `allowed_domains` or `blocked_domains` list on the agent's own `web_fetch` tool. If the redirect target is blocked by the organization's list, the agent's list can't let it through, and the same holds the other way around.